**Q: We're porting a backend Claude integration to a visionOS app. Which Messages API features would we lose by going through Apple's framework?**

With Claude for Foundation Models, the beta Swift package that exposes Claude through Apple's Foundation Models framework on iOS, macOS, visionOS and watchOS 27 (all in beta), the unavailable features include:

- prompt caching controls (caching itself still happens automatically)
- stop sequences
- batch processing
- the Files API
- token counting
- beta headers

All six are missing for the same reason: the Foundation Models provider protocol has nothing that represents them, and the package only surfaces what that protocol can express. Treat the list as examples of that rule, since any other feature Apple's protocol cannot represent is unavailable as well.